**Wiring a colleague's folders into a TypeScript agent**

A teammate hands Ruben two folders of extras for the company's TypeScript build bot and says, "Make the agent use these." One folder is next to his script and the other is in a fixed location on the machine. Ruben already calls Claude through the TypeScript Agent SDK but has never attached anything like this.

The folders are plugins, which extend Claude Code with skills, agents, hooks or MCP servers. In the TypeScript Claude Agent SDK, he imports `query` from `@anthropic-ai/claude-agent-sdk` and lists each folder in `options.plugins` as an object with `type: "local"` and a `path`. He reads the session's messages with `for await`:

```typescript
import { query } from "@anthropic-ai/claude-agent-sdk";

for await (const message of query({
  prompt: "Hello",
  options: {
    plugins: [
      { type: "local", path: "./my-plugin" },
      { type: "local", path: "/absolute/path/to/another-plugin" }
    ]
  }
})) {
  // Plugin commands, agents, and other features are now available
}
```